**I inherited a service that calls the Claude API, and nobody remembers which workspace its credential is tied to. Any quick way to find out?**

Make a request and read the response headers. The `anthropic-workspace-id` header gives the ID of the workspace that the request's credential resolved to:

```
anthropic-workspace-id: wrkspc_01AbCdEfGhJkLmNpQrStUvWx
```

The Claude API returns this header even when the workspace is your organization's default workspace, so a credential that resolves to the default still produces a value. If the owning organization is also unclear, check `anthropic-organization-id` in the same response. That header holds the ID of the organization that the request's credential belongs to.